`input_tokens` in the `usage` object of a Claude API response counts only uncached tokens, which are charged at full cost. Prompt caching activity appears in two sibling fields. `cache_creation_input_tokens` counts tokens written to the cache, at roughly 1.25x cost. `cache_read_input_tokens` counts tokens served from the cache, at a reduced price that is different from model to model. In the Python SDK:

```python
print(response.usage.input_tokens)
print(response.usage.cache_creation_input_tokens)
print(response.usage.cache_read_input_tokens)
```